**Case Study: Memory Folders and Pokémon**

Long-running agents can exceed the limit of a single context window. Anthropic's April 2026 article on agent harness design questioned a common response, the assumption that memory systems should rely on retrieval infrastructure around the model. Much of Anthropic's work, it said, had focused on giving Claude simple ways to choose for itself what to persist, such as compaction (summarizing past context) and a memory folder.

A memory folder lets Claude write context to files and read them back as needed. Anthropic reported that it lifted Sonnet 4.5's accuracy on BrowseComp-Plus from 60.4% to 67.2%. Separately, the article lists the memory tool, Agent Skills and programmatic tool calling as all built from the bash and text editor tools, the same two tools in which Claude Code is grounded.

Anthropic compared two models playing Pokémon with a memory folder. Sonnet 3.5 treated memory as a transcript, recording what non-player characters said rather than what mattered. After 14,000 steps it was still in the second town and had 31 files, including two near-duplicates about caterpillar Pokémon. An excerpt of its notes:

```
caterpie_weedle_info:
- Caterpie and Weedle are both caterpillar Pokémon.
- Caterpie is a caterpillar Pokémon that does not have poison.
- Weedle is a caterpillar Pokémon that does have poison.
```

At the same step count, Opus 4.6 held three gym badges and kept 10 files organized into directories. It also had a learnings file distilled from its own failures, which included these entries:

```
/gameplay/learnings.md:
- Bellsprout Sleep+Wrap combo: KO FAST with BITE before Sleep
  Powder lands. Don't let it set up!
- Gen 1 Bag Limit: 20 items max. Toss unneeded TMs before dungeons.
```